A product manager holding interview notes, survey results and customer feedback, and wanting structured insights from them, would reach for the `/synthesize-research` skill in Claude Cowork. When the need is instead to create a product roadmap, bring one up to date, or change its priorities, the matching skill is `/roadmap-update`. Both come with the Product Management plugin.